Halfway through building a catalogue assistant for a public library, a Rust developer sketches a wrapper module on a whiteboard. It has to send documents to Claude, see what has already been sent, look up details about one item, fetch results back and clear out old material. She also pencils in a configuration slot for an opt-in header.

The Files API in the Anthropic Rust SDK covers the whole sketch. It lets an application upload a file and then refer to that file by ID. Calling `client.files()` returns a client with five methods:

- `upload` sends a file.
- `list` lists files.
- `retrieve_metadata` fetches a file's metadata.
- `download` fetches a file that Claude created.
- `delete` removes a file.

```rust
let file = client.files().upload(upload).await?;
```

The header slot can be erased from the whiteboard, since `client.files()` is used with no beta header.